Editors are people you invite to edit an artifact, and they can do more than visitors when that artifact is on your Claude profile. Visitors can't add, change, or delete its saved data, but Editors can. What Editors add can show on your profile, and they can invite other Editors. Live features, like shared cursors or multiplayer, don't work for visitors, and you can't see who's visiting. Claude profiles are in beta on Ultra plans.